`autoUpdate` is an optional Boolean that sits next to `source` in an entry of `extraKnownMarketplaces`, the Claude Code setting that registers plugin marketplaces. Set to `true`, it includes the marketplace and its installed plugins in background auto-update. If the field is omitted, the default depends on the marketplace: `true` for `claude-plugins-official` and most other official Anthropic marketplaces, `false` for third-party ones.

```json
{
  "extraKnownMarketplaces": {
    "acme-tools": {
      "source": {
        "source": "github",
        "repo": "acme-corp/claude-plugins"
      },
      "autoUpdate": true
    }
  }
}
```